**One edit for a bigger sign-in control**

Enlarging "Sign up with Claude" for a landing page doesn't call for touching height, padding, gap or logo one by one. They all grow with the text, while the border and the focus outline keep their measurements. The value to change is not the `0.875rem` within the `font: 500 0.875rem/1.4286 ...` shorthand. For the Claude button in Claude Platform OAuth (beta), the correct place is the separate `font-size` line, which starts out as `font-size: 0.875rem`:

```css
font-size: 1rem;
```